# How to bring up an OpenShell 0.1.2 TLS gateway on Docker Desktop for macOS

The openshell-policy project in Anthropic's claude-quickstarts repository is a reference implementation that runs Claude Managed Agents tools in NVIDIA OpenShell sandboxes. Its ISSUES.md records several startup traps seen on OpenShell 0.1.2 with the docker compute driver, on Docker Desktop 29.8 and Apple silicon. These steps avoid them.

1. **Set the guest TLS keys.** With TLS on and the docker driver, the gateway needed `guest_tls_ca`, `guest_tls_cert` and `guest_tls_key` in `[openshell.gateway]`. OpenShell's example, `deploy/docker/gateway.toml`, did not mention them. The project's `stack/openshell/gateway.toml` sets them.

2. **Do not treat a clean preflight as proof.** This command exited 0 on a v2 config with `compute_driver = "docker"`, TLS (`OPENSHELL_TLS_CERT`/`_KEY`/`_CLIENT_CA`) and `gateway_jwt` but no `guest_tls_*` keys:

```
openshell-gateway --config … config preflight
```

   Startup then failed, and the container restarted in a loop.

3. **Clean up after failed starts.** After a few failures, a stopped extractor container named `/openshell-supervisor-extract-1-0` stayed behind. It blocked the next start even with a fixed config and had to be removed by hand.

4. **Put the gateway on the VM's host network.** Each sandbox's supervisor container used host networking and dialed `127.0.0.1:<port>`. On Docker Desktop that address is the Linux VM's loopback, so a gateway published on a Mac host port was out of reach. The project runs the gateway with `network_mode: host` in `stack/openshell/docker-compose.yml`.

5. **Run the tools beside it.** The Mac cannot reach a gateway on the VM's host network, so the project runs the CLI, the prover and agentpolicy in an ops container next to the gateway (`scripts/ops`).